**Q: Anthropic has a model I want, but autocomplete in Xcode doesn't offer it. I guess I'm stuck until the Swift package updates?**

You can use it now. In Claude for Foundation Models (the beta Swift package for Apple's Foundation Models framework), new models do ship as new constants in package releases, and `ClaudeModel` in Xcode shows which ones your installed version has. For an ID that isn't compiled in, build the `ClaudeModel` yourself and declare its capabilities explicitly. Here `auth` stands for your credential:

```swift
let model = ClaudeModel(
  id: "claude-experimental-x",
  capabilities: .init(samplingParams: false, effortLevels: [.low, .high])
)
ClaudeLanguageModel(name: model, auth: auth)
```

Replace the ID with the real one and describe what that model accepts. The package deliberately has no shorthand that guesses, and sending a field the model rejects is a hard error.